**What if an adverse event isn't covered by our grading system? Does the clinical-trial-protocol skill's template offer a fallback?**

It does. The NIH/FDA protocol template in Anthropic's clinical-trial-protocol skill includes customizable example text with three severity levels for adverse events that the protocol-defined grading system leaves out:

- **Mild** events need minimal or no treatment and do not interfere with the participant's daily activities.
- **Moderate** events bring a low level of inconvenience or concern with the therapeutic measures, and may cause some interference with functioning.
- **Severe** events interrupt usual daily activity, may require systemic drug therapy or other treatment, and are usually potentially life-threatening or incapacitating.